`CreateStreaming`, a method on `client.Messages` in the Claude API C# SDK, accepts a `MessageCreateParams` and yields the response as `RawMessageStreamEvent` items. The calling code reads those items one after another with `await foreach`. Every pass over such a stream sends a new request, so the loop should run once per stream.

```csharp
var parameters = new MessageCreateParams
{
    Model = "claude-opus-5-6",
    MaxTokens = 64000,
    Messages = [new UserMessageParam { Content = "Describe a lighthouse" }]
};

await foreach (RawMessageStreamEvent streamEvent in client.Messages.CreateStreaming(parameters))
{
    // inspect streamEvent here
}
```